A freelance developer wants to try editing a stored agent note from his terminal before writing any application code. He has an API key and both IDs but is unsure which headers to send.

On the Claude API, Update a Memory is a beta endpoint for memory stores, and the curl call uses the beta header value `agent-memory-2026-07-22`:

```bash
curl https://api.anthropic.com/v1/memory_stores/$MEMORY_STORE_ID/memories/$MEMORY_ID \
    -H 'Content-Type: application/json' \
    -H 'anthropic-version: 2026-10-21' \
    -H 'anthropic-beta: agent-memory-2026-07-22' \
    -H "Authorization: Bearer $ANTHROPIC_API_KEY" \
    -d '{}'
```

The key travels as a bearer token in the `Authorization` header, and `anthropic-version` is set to `2026-10-21`. The body here is an empty JSON object; he fills it with any of the optional parameters `content`, `path` and `precondition` to make a real change. The endpoint also accepts an optional `anthropic-workspace-id` header.